An astronomy club's volunteer has a Python script that sets up an agent to organize telescope images. Before any sorting, she wants the agent to report which files it can see, and she needs the exact call that hands it that instruction.

In Claude Managed Agents (beta), an existing session gets a task through `client.beta.sessions.events.send`. The first argument is the session ID, and `events` is a list. Here `client` is the Python SDK client and `session` was created earlier:

```python
client.beta.sessions.events.send(
    session.id,
    events=[
        {
            "type": "user.message",
            "content": [
                {"type": "text", "text": "List the files in the working directory."}
            ],
        },
    ],
)
```

The `content` of the `user.message` event is a list that holds a `text` block, and the instruction sits in that block's `text` field. On Amazon Bedrock, most session samples need changes.